Porting a small Ruby prototype of a donation thank-you writer to PHP, a nonprofit's developer translates the Claude client name by guesswork and gets it wrong. The app uses Claude Platform on AWS, whose SDK client is in beta and is spelled differently across languages. Its general name is `AnthropicAWS`, with these variants:

| Language | Client |
| --- | --- |
| Ruby | `Anthropic::AWSClient` |
| PHP | `Anthropic\Aws\Client` |
| TypeScript | `AnthropicAws` |
| C# | `AnthropicAwsClient` |
| Go | `anthropicaws.NewClient()` |
| Java | `AwsBackend` |
| Rust | `aws::Client` |

The port therefore replaces `Anthropic::AWSClient` with `Anthropic\Aws\Client`. Names containing "Bedrock" belong to other offerings. `AnthropicBedrockMantle` is the client for Amazon Bedrock's `bedrock-mantle`, and `AnthropicBedrock` or the Bedrock SDK is used with `bedrock-runtime`.